**How to Check a Draft's Table of Contents Against the Skill's Outline**

The protocol foundation step (Step 2, `02-protocol-foundation.md`) of the clinical-trial-protocol skill in Anthropic's anthropics/healthcare repository tells Claude: "Use the below table of contents exactly!" A reviewer can test a draft as follows.

1. **Confirm the opening.** The Statement of Compliance precedes all numbered sections.

2. **Count eleven sections in order.** They are Protocol Summary; Introduction; Objectives and Endpoints; Study Design; Study Population; Study Intervention; Study Intervention Discontinuation and Participant Discontinuation/Withdrawal; Study Assessments and Procedures; Statistical Considerations; Supporting Documentation and Operational Considerations; and References.

3. **Inspect Section 9.** It should show 9.1 Statistical Hypotheses, 9.2 Sample Size Determination, 9.3 Populations for Analyses and 9.4 Statistical Analyses. Nine entries belong under 9.4: general approach, analysis of the primary efficacy endpoint(s), analysis of the secondary endpoint(s), safety analyses, baseline descriptive statistics, planned interim analyses, sub-group analyses, tabulation of individual participant data, and exploratory analyses.

4. **Count twelve entries under 10.1**, Regulatory, Ethical, and Study Oversight Considerations. Entries 10.1.1 to 10.1.6 are Informed Consent Process, Study Discontinuation and Closure, Confidentiality and Privacy, Future Use of Stored Specimens and Data, Key Roles and Study Governance, and Safety Oversight. Entries 10.1.7 to 10.1.12 are Clinical Monitoring, Quality Assurance and Quality Control, Data Handling and Record Keeping, Protocol Deviations, Publication and Data Sharing Policy, and Conflict of Interest Policy.

5. **Check the end of Section 10.** Additional Considerations (10.2), Abbreviations (10.3) and Protocol Amendment History (10.4) come last, just ahead of Section 11.

A matching outline does not make the draft final. The skill's README says its protocols do not substitute for professional biostatistician review, FDA Pre-Submission meetings or legal review.